`shopify` and `woocommerce` are store-specific skills in Windsor.ai for E-commerce, a plugin in the Claude marketplace. The `shopify` skill analyzes and updates a Shopify store through Windsor.ai, covering orders, sales, revenue, average order value, refunds, products, variants, inventory, customers and discounts. The `woocommerce` skill analyzes and updates a WooCommerce store, covering orders, revenue, products, stock and coupons, and it can update a product or change an order status.